A freelancer is handing over a wedding-planning assistant to a client who will not have an engineer on call. The client wants one line in the handover notes saying how long the assistant's model, Claude Opus 5 (`claude-opus-5`), can be counted on.

The figure to write down is the retirement commitment: Claude Opus 5 will be retired not sooner than July 24, 2027. The wording matters. The date is a floor, the earliest that retirement can happen, and it does not announce a shutdown on that day.

An accurate note reads: "Claude Opus 5 is a legacy model, still available, with retirement not sooner than July 24, 2027." The freelancer can add that Claude Opus 5.6 is the current Opus model and the one to consider migrating to.